**Comparing the two tool groups of Rapid7 Platform MCP**

The Claude marketplace listing for the Rapid7 Platform MCP plugin names ten tools, which fall into two groups of unequal size. A group is recognised by its prefix, the text before the dot in a tool's identifier.

| | First group | Second group |
|---|---|---|
| Prefix | `mcpidrcore` | `mcplogsearch` |
| Name pattern | `mcp_idr_core_*` | `mcp_log_search_*` |
| Number of tools | Four | Six |
| Verbs in the names | `get`, `list` | `inspect`, `list`, `query` |

Only the verb `list` occurs in both groups. Under `mcpidrcore` it appears in `mcpidrcore.mcp_idr_core_list_investigations` and `mcpidrcore.mcp_idr_core_list_investigation_alerts`. Under `mcplogsearch` it appears in `mcplogsearch.mcp_log_search_list_logs` and `mcplogsearch.mcp_log_search_list_pcqs`. Each group thus has exactly two `list` tools.

The other verbs belong to one group alone. The verb `get` is found only in the first group, in `mcpidrcore.mcp_idr_core_get_health_metrics` and `mcpidrcore.mcp_idr_core_get_investigation`. With the two `list` tools, these complete the set of four.

In the second group, `inspect` is used once, in `mcplogsearch.mcp_log_search_inspect_log`. The verb `query` is used three times, in `mcplogsearch.mcp_log_search_query_logs_start`, `mcplogsearch.mcp_log_search_query_logs_poll` and `mcplogsearch.mcp_log_search_query_pcq`. One `inspect` tool, two `list` tools and three `query` tools add up to six.

The nouns in the names also separate the groups. The `mcpidrcore` names mention health metrics, investigations and investigation alerts, while the `mcplogsearch` names mention either logs or `pcq`. Counted across the whole Rapid7 Platform MCP plugin, the ten identifiers contain four `list` tools, three `query` tools, two `get` tools and one `inspect` tool.